Whether a user of Claude Desktop on third-party (3P) can use a newly saved skill or plugin depends on how its security scan ended. Two outcomes keep the saved version out of use: the version failed, or the scan produced no result. Skill scanning labels these **Blocked** and **Not reviewed**. The other two outcomes let the user go ahead, and skill scanning labels them **Pass** and **Caution**.